**Picking a zip file when your organization has both imports**

Some Claude for Government organizations can import into Claude Desktop in two ways: from Claude for Government Web, or from a zip file exported on another computer. For the zip file, find the **From another computer** row and click **Choose file…**. That row is on the first screen of the import dialog in those organizations, which is titled **Choose where to import from**.